**Q: I approve NDAs for our team. What will a YELLOW triage from the commercial-legal plugin put in front of me?**

In the nda-review skill of Anthropic's commercial-legal plugin (claude-for-legal repository), YELLOW means specific items need a lawyer's eyes. The output opens with an executive summary of one-line actionable edits, such as "Strike non-solicit clause (Section 6)".

Each flagged item then lists its section of the NDA, what it is, and why it was flagged: either the playbook position it hits or "playbook is silent on this". It also carries legal risk and business friction ratings and a likely resolution, which is accept, push back on a specific point, or depends on deal context. A table of the checks that passed follows. The next step is to ask you about the flagged items, then route to signature if you're okay with it.